**Q: We pin Opus versions and upgrade slowly. How far back does thinking support go in the Claude Opus line?**

Back to `claude-opus-4-5-20251101`. Thinking, the work Claude does to reason through a problem before it answers, is a stable Claude Platform feature that seven Opus models support:

- `claude-opus-5-6`
- `claude-opus-5-5`
- `claude-opus-5`
- `claude-opus-4-8`
- `claude-opus-4-7`
- `claude-opus-4-6`
- `claude-opus-4-5-20251101`

Copy the IDs exactly. Only the oldest one in this list carries a date suffix (`20251101`). If your pinned version appears here, it supports thinking.